**Our audit feed has an entry called `org_hipaa_claude_code_cowork_restrictions_deferred`. Does that mean somebody switched HIPAA protections on for Claude Code?**

No, it means the opposite. In the Compliance API activity feed, which you query with `GET /v1/compliance/activities`, that activity type records that the HIPAA configuration for Claude Code (local mode) and Cowork (local mode) was left off for your organization at the time the configuration launched. It does not come on later by itself: the configuration stays off until it is applied. If it has since been applied, the feed shows a different activity type, `org_hipaa_claude_code_cowork_restrictions_enabled`. To find the deferred record on its own, pass its type name in the `activity_types[]` query parameter.